To redesign an inefficient business process, steps that aren't needed are removed, work is automated where that is possible, the number of handoffs is cut, independent steps are run in parallel, and checkpoints are added rather than gates. These five moves are what Claude is told to do in step 3 of the `process-optimization` skill in Anthropic's Operations plugin, a step titled "Design Future State".